Owen, a DevOps engineer, did all the earlier setup for his team's on-call assistant from his laptop terminal. Now he wants to go live and asks whether he can finish there too.

He cannot. In the `oncall-setup` skill of Anthropic's oncall-kit, Phases 0–3 work from either a local Claude Code session or Slack, but Phase 4 (Install) only works from the Slack channel. It begins by verifying channel connectivity, with a checklist that a human carries out. First, in the on-call channel and in each alert channel to be watched, someone runs:

```
/invite @Claude
```

Second, an Owner adds the repo to the channel's access bundle. The kit's `TAG-SETUP.md` separates what Owen can do himself from what needs his Claude org Owner and includes a paste-ready request message.